**`AnthropicClientAsync` needs no `async()` step**

`AnthropicClientAsync` is the Anthropic Java SDK client that is asynchronous as soon as it is built. You get one from `AnthropicOkHttpClientAsync` and call the Claude API on it directly. It supports the same options as the synchronous client. The difference is in the results, since most of its methods return `CompletableFuture`s.

```java
AnthropicClientAsync client = AnthropicOkHttpClientAsync.fromEnv();

MessageCreateParams params = MessageCreateParams.builder()
    .maxTokens(1024L)
    .addUserMessage("Hello, Claude")
    .model(Model.CLAUDE_OPUS_5_6)
    .build();

CompletableFuture<Message> message = client.messages().create(params);
```